**Q: When I rotate the MCP OAuth access token on an `anthropic_beta_vault_credential`, the expiry gets refreshed along with it, right?**

No. In the Anthropic Terraform provider, the expiry lives in a separate argument, `auth.mcp_oauth.expires_at`, which states when `access_token_wo` (the write-only OAuth access token) expires. If you change `access_token_wo` and leave `expires_at` alone, the new token keeps the old expiry. Set `expires_at` to the new token's expiry in the same change. The value is a timestamp in RFC 3339 format and must be in the future. A rotation therefore touches three arguments: `access_token_wo`, `expires_at`, and `access_token_wo_version`, the number whose change sends the new token to the API.